**Q: I'd like to see which of my customers caused each Claude API request in our OpenTelemetry traces. Can I just tag requests with their email address?**

You can tag requests by user, but an email address won't survive. The mechanism is baggage, a set of key-value pairs that travels in a request's W3C `baggage` header. Send an entry named `user.id` holding your end user's ID, and the Claude API sets `user.id` on that request's API spans.

Choose an opaque value, such as `4f2a`. To protect user privacy, the API discards any `user.id` containing an email address. One exception also applies: organizations with a HIPAA or FERPA data-handling restriction with Anthropic don't get `user.id` on API spans.